**Q: I've wired up `onAuthenticationReturn` from the Zoom plugin's Windows auth template. What other methods are in that class, and which one tells me to authenticate again?**

The `AuthServiceEventListener` template in the partner-built Zoom plugin's Windows Meeting SDK reference (Anthropic's knowledge-work-plugins repository) implements four more methods. `onLoginReturnWithReason(LOGINSTATUS ret, IAccountInfo* info, LoginFailReason reason)` is for login status, and its body holds only a placeholder comment. `onLogout()` prints "Logged out", and `onZoomIdentityExpired()` prints "Zoom identity expired". The one you want is `onZoomAuthIdentityExpired()`, which signals that the app needs to re-authenticate. As written, it only logs the message:

```cpp
void AuthServiceEventListener::onZoomAuthIdentityExpired() {
    std::cout << "Zoom auth identity expired - need to re-authenticate" << std::endl;
}
```